Late vendor reviews were a recurring problem at Jamf, even though the review had 12 questions and clear steps. The cause, Nick Benyo told Anthropic, was the startup cost of researching a vendor's capabilities by hand. Jamf's answer handles the research and drafts the responses, then takes the reviewer through every answer for approval. Benyo, a Software Engineer at Jamf, said the human still makes the decisions, while Cowork keeps the process from stalling or returning the wrong data. The tool is a software vendor review skill built in Claude Cowork.